**We moved our site recently and Google traffic has fallen since. I'm fairly new to SEO. Does the Google Search Console – Automations.app plugin have anything for working out why?**

It does: the `gsc-click-drop-diagnosis` skill. According to the plugin's listing in the Claude marketplace, this skill investigates a decline in Google Search clicks or impressions, and post-migration changes are explicitly part of what it covers. The investigation also takes in four other factors: demand, rankings, CTR (click-through rate) and coverage changes. A migration is therefore one of several things the skill looks at, and you can use it for a drop that has no site move behind it. It is one of 12 skills in the plugin, all of which the listing describes as read-only.